**Q: For a chat UI on Claude Fable 5, I'd like to show users the model's full raw reasoning, and maybe tidy it up before the next turn. Doable?**

Only partly. Claude Fable 5 and Claude Mythos 5 never return the raw chain of thought. They launched on June 9, 2026 with `thinking.display` defaulting to `"omitted"`, matching Claude Opus 4.8, Claude Opus 4.7 and Claude Mythos Preview. What you can show is a readable summary, which you request by setting this field inside `thinking`:

```
display: "summarized"
```

Don't tidy what you send back. In a multi-turn conversation on the same model, pass the thinking blocks back unchanged.